**Q: What's the actual call sequence when a model switches an MCP server on and off at runtime?**

Take a CRM task in a Model Context Protocol (MCP) host that uses dynamic server management, meaning servers are connected on demand. The model calls `search_available_servers("CRM")`. The host queries its registry and reports that a Salesforce server is available, though not yet connected. Next the model calls `enable_server("salesforce")`. The host then sends two requests to that server: `server/discover`, which returns supported versions and capabilities, and `tools/list`, which returns tool definitions. It tells the model the server is connected. After the task is complete, the model calls `disable_server("salesforce")`, and the host disconnects the server and frees the context.